**Cell selection in spreadsheets via Claude computer use: which actions? And will it work first try?**

Use the fine-grained mouse control actions, `left_mouse_down` and `left_mouse_up`, together with modifier-key combinations. Those are what Anthropic recommends for selecting individual cells when Claude works in a spreadsheet through the computer use tool, the feature that gives it screenshot, mouse, and keyboard control of a desktop. A first-try success isn't assured. Spreadsheet interaction is a listed limitation, and complex spreadsheet operations might still require multiple attempts even when these actions are used. Allow for repeat attempts in your agent loop, and verify the outcome by reviewing Claude's actions and logs.